Changing a website's content, offers and layout together as a visitor's circumstances shift depends, in Netomi's design, on continuous interpretation of the scene. That scene covers the customer's actions, the elements currently on screen and the relationships among them. Netomi CEO Puneet Mehta assigns this job to the first of three new technologies that work together in the company's rethought architecture for ADX (Agentic Digital Experience). He calls it the stream-based agentic runtime.